**What to have ready before scheduling Sentry triage on Managed Agents**

Triage needs access on two sides. For Sentry, that means an account that can reach the organization and project whose issues will be ranked. For Anthropic, a single `ant auth login` is enough, or `ANTHROPIC_API_KEY` can be placed in `.env` instead. The tooling consists of Claude Code, uv, `jq` and the `ant` CLI at 2.0 or later, which `brew install anthropics/tap/ant` provides. Those items together are the prerequisites of the Sentry triage quickstart, the scheduled Claude Managed Agent in anthropics/claude-quickstarts.